**Q: How can I tell if Claude Tag can actually get to the files I need before I give it a task?**

Ask it in the channel where you plan to post the work:

```
@Claude what can you access from this channel?
```

Compare the answer with the inputs your task depends on: the tools, the files and the threads. If something is missing, you have two options. You can move the task to a different channel that does have what is needed, or you can ask your admin to connect the tool. This check belongs to the first step of delegating, picking the work, so do it before you write the full request.